**We already send Zoom chat messages with `POST /v2/chat/users/me/messages`. Now we're adding a bot, and I assume it posts through the same endpoint. Correct?**

No, the bot message has its own endpoint. The API reference in the team-chat skill of the Zoom plugin, a partner-built Claude plugin in Anthropic's knowledge-work-plugins repository, separates two APIs. The endpoint you use now belongs to the Team Chat API, which works at the user level. The Zoom Chatbot API works at the bot level, and according to that reference a bot message is sent with this request:

```
POST /v2/im/chat/messages
```

The plugin's reference lists only the method and path for the bot call. It is intentionally lightweight and recommends Zoom's official REST reference for the authoritative schema.